**Forum thread: "I put my best model first and got a 400"**

**Question.** I'm trying the advisor tool on the Claude API for a SQL-writing assistant. I assumed the strongest model belongs at the top of the request, so I sent the fragment below. The API answers with `400 invalid_request_error`. What did I miss?

```json
{
  "model": "claude-opus-5-6",
  "tools": [
    {"type": "advisor_20260301", "name": "advisor", "model": "claude-sonnet-5"}
  ]
}
```

**Accepted answer.** Your type and name are right: the advisor is a server-side tool, currently in beta, declared as `advisor_20260301` with the name `advisor`. The two `model` values are the wrong way round.

The top-level `model` names the *executor*, the faster and cheaper model that generates most of the tokens. The `model` inside the tool entry names the *advisor*, the more intelligent model that the executor consults for planning and that gives strategic guidance partway through generation. The API requires the advisor to be at least as capable as the executor and rejects invalid pairs with the error you saw. Claude Sonnet 5 is not a valid advisor for a Claude Opus 5.6 executor, but the reverse pair is valid:

```json
{
  "model": "claude-sonnet-5",
  "tools": [
    {"type": "advisor_20260301", "name": "advisor", "model": "claude-opus-5-6"}
  ]
}
```

Now Claude Sonnet 5 writes the bulk of the output and Claude Opus 5.6 contributes the planning.

**Comment.** One catch with the corrected version: Claude Opus 5.6 requires data retention. If your organization doesn't meet that requirement, the swap alone won't clear the error, because that case also returns `400 invalid_request_error`. Use `claude-opus-5-5` in the tool entry then.